# The Advisor in Claude Managed Agents

Choosing a model for an agent involves a trade-off. Running every turn on the most capable model is safe and expensive. A mid-tier model is cheap until the agent reaches the one decision that needed more judgment, and by then it has committed. The usual fix is escalation built by hand: detect the hard case, package the context, call a bigger model, and splice the answer back in.

Claude Managed Agents (beta, header `managed-agents-2026-04-01`) offers this escalation inside the session through an *advisor*. The *working model* is the model that runs the agent's turns, and the advisor is a second, more capable model that the working model can consult in the middle of a turn. On a call, the platform shows the advisor model the conversation so far, hands its guidance back to the working model at the point of the call, and lets sampling continue.

Every consultation gets its own short-lived platform thread with separate token usage, which makes both its timing and its exact cost visible. The thread is fresh each time and terminates itself on delivery. The consulting thread stays in `running` status throughout.

On the primary event stream, a consultation is not an `agent.tool_use` event. It shows up as the lifecycle of a thread named `anthropic.advisor`, in this order:

```
session.thread_created
session.thread_status_running
agent.thread_message_received     (advice in content)
session.thread_status_idle
session.thread_status_terminated
```

Seen from outside, the primary thread pauses, an advisor thread appears and disappears, and the primary thread resumes with the guidance folded in.